**Restarting Claude for Desktop properly**

A proper restart of Claude for Desktop requires fully quitting the application. Closing its window does not end the app, and any changes to your Model Context Protocol (MCP) server configuration will not take effect that way. After editing `claude_desktop_config.json`, save the file, quit Claude for Desktop entirely, and then launch it again so that the new server settings are picked up.